A head of product is frustrated that ideas sit in documents for months before developers see anything concrete, and that checking finished code consumes a working week. She asks how other organizations have shortened both waits. IDC, the technology intelligence firm, shortened them with Claude Code, according to Anthropic's October 28, 2026 article. At the front of the process, IDC's product managers used Claude Code to build working prototypes before engineering started, which cut the time for a feature to reach engineering from months to weeks. Later in the process, IDC's engineers used Claude Code to run tests in parallel, and a code review that once filled five days was done in about 30 minutes. These figures describe IDC's own results as the article reported them.